`lead-triage`, a skill in Anthropic's Small Business plugin, is built around HubSpot leads but also works without HubSpot. The business owner pastes or uploads the lead list, which can be a CSV export or even a rough list. Scoring and talking points run the same way. What differs is the output: the ranked call list comes back as chat plus a file instead of being written to the CRM.